Claude Sonnet 5.5 usually repairs a misnamed tool call one turn later if it's told exactly which name was expected. The mistakes in question are occasional: a declared tool called with different letter case, or a known parameter passed under a slightly different name. A harness, the application code running the tools, that declines to accept such a call doesn't need to treat it as fatal. It can put the exact name in a `tool_result` marked `is_error: true`.